`CLAUDE-SECURITY-RESULTS.md`, the human-readable report of the Claude Security plugin for Claude Code, follows a fixed shape set by the plugin's report spec. Under the title comes one paragraph stating what was scanned (path, revision, mode, scope), when, at what effort, and the headline: how many findings at what severities, or that there were none. Three headed parts follow:

```markdown
# Claude Security results

## Coverage

## Findings

## What was verified
```